**We write in Go, and our agent uses subagents and workflows. Do I enable async tools separately for each of those?**

One setting on the session is enough. In Claude Managed Agents (beta), async tools let the agent keep working while its tool calls run, and you turn them on in the request that creates the session. The API parameter is `async_tools`, and its value is:

```json
{"type": "enabled"}
```

Go and C# name the field `AsyncTools`, while Java and PHP name it `asyncTools`. That single setting applies to the primary thread, to subagents, and to the threads of workflow runs, so there's nothing to repeat per thread. Decide up front, because once the session exists the setting can't be changed.